Claude Whiteboards counts toward your plan's usage limits in the same way as the rest of your work with Claude. The feature is a shared board where you talk, type, or sketch and Claude organizes your ideas. It is in beta on Pro, Max, Ultra, Team, and Enterprise plans, and using it draws on the limits of whichever plan you have.